**Is the higher setting earning its price?**

Teams sometimes keep Claude API effort high out of worry that quality would fall otherwise. Measurement replaces the worry. If results barely move when effort drops, the lower setting is enough for that workload, and the sweep's curve is called flat. If results fall away clearly at the lower setting, the extra spend is justified by evidence, and the curve is called steep.